**Warning about the auto-allow sandbox mode in Claude Code**

Auto-allow, the Claude Code sandbox mode that approves most sandboxed Bash commands for you, carries two risks. Bash commands can change or delete files with no prompt in folders that sandboxed commands can write to. In addition, a script that a command writes in such a folder can later run outside the sandbox. Claude can ask to rerun the script unsandboxed, for example, or you might run it yourself.